**Beta headers and existing prompt cache entries**

Beta headers introduced partway through a conversation did not cost any cached tokens in Anthropic's test of October 21, 2026. A first per-message effort change may send such a header. In all 54 trials, the request read everything its predecessor had cached. A system message sent without a beta header also read everything, in all 15 trials. Conversations of 5,000 tokens ran on Claude Fable 5.1, Claude Opus 5.5, Claude Sonnet 5.5, and Claude Haiku 5.5; conversations of 100,000 tokens ran on all of them except Claude Fable 5.1. Replies were one word long.